Less traffic than expected may be reaching your AI security server under Claude Enterprise Inference hooks. Perhaps Slack conversations with Claude Tag and API key requests, which have no member attached, are missing. Perhaps a custom role with **Capability access** of **All capabilities** or **All generally available** was never picked and so isn't counted. Or no member is inspected, because nobody set to **Custom roles** holds a chosen role. Each is expected behavior when **Inspect** is set to **Only selected roles**.